When the app window opens as expected but no chat, task, or Code session will start, Claude Desktop on third-party (3P) has two suspects to rule out. First, look for a download that did not complete, either of the VM workspace or of the Claude CLI binary (the agent helper). Second, check the endpoint security software on that device. This pair of checks applies to the case where the app itself launches normally.